**Finding where a local session belongs**

Two values place a Claude Compliance API local session within an organization's structure. The first is a UUID for the child organization that the session belongs to, and it is reported as the string `organization_uuid`. The second points to a workspace through a tagged ID starting with `wrkspc_`. Some sessions have no workspace attribution, and for those the value is null, so code has to allow for that when reading `workspace_id`.